**"Does it move risk?"**

"Does it move risk?" is the third question that a Claude Enterprise administrator asks of each new Claude product, after "Who gets it?" and "What does it carry?". It tests whether the product gives Claude a new kind of reach. Reach can be new in three ways: Claude gets into a new class of data, acts with a new degree of autonomy, or appears in front of new people. When the answer is yes, the organization's risk owner should be consulted.